A high school US History teacher requests a lesson, and the first standards lookup returns only elementary-level codes. He would like to know how long the search goes on and what happens if it never lands.

The `k12-lesson-plan-creation` skill (anthropics/k12-teacher-skills) caps the lookup at 3 calls to `find_standard_statement`, the Learning Commons Knowledge Graph tool for finding standards. Results from the wrong grade band or course count as a miss, since they show that the search terms missed. The skill tells Claude to spend the remaining attempts on different keywords, such as the course name, the era or the standard family, and not to fall back early. If 3 calls produce no usable standard, Claude is to stop searching, use the best-matching standard from training knowledge for the grade and topic, and add the partial-coverage footer to the lesson plan.